**Q: As I understand it, the deal lead's brief from deal-team-summary is the exec brief plus extra sections, and the working team's version expands the findings. Correct?**

Yes. In the deal-team-summary skill of Anthropic's corporate-legal plugin (anthropics/claude-for-legal), the deal-lead tier keeps the exec-tier content and adds four parts. Open issues appear by category as red and yellow one-liners that link to the full findings. A progress table tracks each category:

```markdown
| Category | Docs reviewed | Coverage | Reds | Yellows | Status |
|---|---|---|---|---|---|
| [name] | [N/M] | [%] | [N] | [N] | [Complete / In progress / Blocked] |
```

Gaps and follow-ups list outstanding supplemental request items and questions to management, and a "Next 72 hours" section closes it. The working-team tier uses the same structure but gives every finding its full house-format block instead of a one-liner.